**Q: Right now our only alert for Enterprise Frontier Safeguards key or bucket failures is the email from Anthropic. What else can we add?**

Email by itself isn't something to depend on, and a platform offering Enterprise Frontier Safeguards (EFS) has two more sources of warning.

The first is your customers. Ask those who hold their own bucket to watch that new objects are still arriving in it. The second is events: on Claude Platform, you can subscribe to encryption key events and to customer-owned storage events.

When you learn of a failure, tell the customer who holds that key or bucket so they can fix it in their cloud account. Recovery follows the same process as for any other failed key or failed bucket.